**Q: I was skimming a Claude design skill from Anthropic and could swear a fashion designer came up. Who was it, and what's the connection to building interfaces?**

It was Chanel. The frontend-design skill in Anthropic's claude-plugins-official repository tells Claude to consider Chanel's advice, which it gives as: "before leaving the house, take a look in the mirror and remove one accessory."

The advice appears under the heading "Restraint and self-critique" and serves as a model for design restraint. It combines two actions, looking at the result and then taking something away. Both match nearby instructions in the same skill, which ask Claude to critique its work as it builds and to cut any decoration that does not serve the client's brief.